Hannah, a cloud engineer whose company runs Claude Code through Bedrock, signed in to AWS on the command line with `aws login` and wanted Claude Code to work with those same credentials rather than a separate set. Claude Code 2.0.64, released December 10, 2025, added Bedrock support for the AWS Management Console credentials obtained with `aws login`. The change was specific to Claude Code setups that use Bedrock. With 2.0.64 installed, Hannah could obtain her console credentials this way and use them for Claude Code on Bedrock:

```
aws login
```

The release brought one more Bedrock change, improving the efficiency of token counting. Hannah could check whether her installation had reached 2.0.64 by running `claude --version`.